**I saw `read:org_audit` in the scope list and guessed it only covers audit logs. What's it actually for?**

It is broader than that guess. `read:org_audit` is a read-only scope intended for security-audit integrations in Claude Enterprise. A single key holding it reads every `GET` endpoint of the Plugins API, archive downloads included, and also the read endpoints of User management and the Compliance API.

Two limits apply: the scope permits no write of any kind, and it does not permit marketplace validation. Read-only still reaches a long way, though. A `read:org_audit` key can download the files of plugins that live in members' personal marketplaces, the plugin containers that individual members own, and that includes files claude.ai's admin settings do not show. Account for that access when deciding who holds the key.